**How do I know prompt caching is working?**

*Two of us reviewed the pull request and the `cache_control` markers look right. Can we call caching done?*

Not yet. On the Claude API, verify cache hits from usage data, not from code review. The `cache_control` markers set up prompt caching, but well-placed markers don't prove that calls are reading the cache. A change to the model, the tools or a request setting, or an edit to content already sent, can restart the cache even when the markers look fine.

Run real requests and check the usage data for cache reads on calls that repeat a prefix. Those reads are what skip reprocessing and lower time to first token, so they are the evidence to rely on.